"What are the top support themes this week?" and "Search Intercom for conversations about billing errors." are the two prompts that the Intercom plugin's marketplace listing suggests trying in Claude Code. Both are ordinary natural-language requests about the user's Intercom data, one asking for themes and the other for a search. Asking in this way automatically starts the plugin's analysis skill, Intercom Analysis.